`redirectHost` and `redirectPort` set the redirect address for `inferenceIdpOidc`, the managed Claude Code setting (v2.1.347 or later) for company-account sign-in to an LLM gateway. `redirectHost` is a string that accepts `"127.0.0.1"`, the default, or `"localhost"`. `redirectPort` is a number giving the port. Without it, Claude Code picks a free port for each sign-in. This example changes only the host:

```json
{
  "inferenceIdpOidc": {
    "clientId": "YOUR_CLIENT_ID",
    "issuer": "https://login.microsoftonline.com/YOUR_TENANT_ID/v2.0",
    "redirectHost": "localhost"
  }
}
```